**Which Claude models lose fallback credit support if procurement picks the Azure-hosted flavor of Foundry over the Anthropic-hosted one?**

Six of them: Claude Fable 5.2, Claude Fable 5.1, Claude Fable 5, Claude Mythos 5.2, Claude Mythos 5.1 and Claude Opus 5.6. Microsoft Foundry (hosted on Anthropic) lists ten models for fallback credit, and Microsoft Foundry (hosted on Azure) lists four.

The four found on both lists are Claude Opus 5.5, Claude Opus 5, Claude Sonnet 5.6 and Claude Sonnet 5.5. The Azure-hosted list has no Fable or Mythos model at all. On either offering, fallback credit is a beta Messages API feature that reduces the cost of retrying a refused request on another model.